"Show your sign-up steps" applies only to new accounts created while a person signs up with Claude from your connector (beta), and only if your product has such steps. They run after the person is signed in and before the permission screen, in the same browser session. Keep them brief: the authorization request that Claude sent to your server lasts 30 minutes.